**How many attempts a failing Claude API call gets from Java**

Three attempts is the most a Java application will see for one Claude API call when it uses the Anthropic Java SDK with default settings: the first try plus as many as two more. Only certain errors qualify, for example a connection error or a 5xx server error. This behavior is the SDK's default retry setting of two, and it needs no configuration from the developer.